One person's daily Office Agent activity can be read in two shapes through the Claude platform's beta organization Analytics API. If the metrics are confined to one Office product, for one user on one day, the object carrying them is `BetaAnalyticsOfficeProductMetrics`. If they cover that user's day divided up by Office product, the object is `BetaAnalyticsOfficeMetrics`. In each case the unit being measured is an individual user.